The `url` and `file` source types for `image` and `document` blocks are valid in Claude's Messages API but not in token counting. When `messages/count_tokens`, the endpoint that estimates input tokens ahead of sending, receives a block with either kind of source, it responds with an `invalid_request_error`. An image or a PDF can still be counted: its contents must be sent as base64 data inside the block.